Fewer than 1024 characters is the limit for a skill's description in Anthropic's Claude for Legal repository, because that text acts as the trigger signal. The `description` field is one of three frontmatter fields, alongside `name` and `argument-hint`, and pure-reference skills are also marked `user-invocable: false`. Users call a skill with the pattern `/<plugin>:<skill-name>`; for example, the case-brief skill in the law-student plugin is run as:

```
/law-student:case-brief
```

Contributors put a new skill under `<plugin>/skills/<skill-name>/SKILL.md`.